**A status line that stops changing mid-run**

Picture a research agent on Claude Fable 5.1 whose interface prints the latest note Claude wrote before calling a tool. Far into a run of back-to-back tool calls, the line stays unchanged although calls keep arriving. This is expected: long tool-call chains reduce how often Claude writes those notes, named progress updates on Claude Platform. The feature is in beta, and the same drop applies to the other supported models, such as Claude Opus 5.6 and Claude Sonnet 5.5. Higher effort is the other condition known to lower the count.